**Where's the label field when creating a Cloud KMS key in the Google Cloud console for Claude? And which options do I pick above it?**

The label is under **Additional settings**. For a Claude customer-managed encryption key (CMEK), go to the Key management page, open or create a key ring, click **Create key** and enter a name. Then select:

- **Protection level:** HSM
- **Key material:** Generated key
- **Purpose:** Symmetric encrypt/decrypt
- **Algorithm:** Google symmetric key

Next click **Additional settings** and **Add label**. Set **Key 1** to `anthropic-org-<ORGANIZATION_UUID>` and **Value 1** to `true`, where the UUID is your Anthropic organization ID in lowercase, without `org_`. Enter the label first, then click **Create**.